**Q: TodoWrite and TaskCreate vanished from my agent. Aren't they always on by default in the TypeScript Claude Agent SDK?**

They are no longer default on every model. Version 0.3.268 of the TypeScript Claude Agent SDK made the task-tracking tools (TaskCreate, TaskGet, TaskUpdate, TaskList and TodoWrite) default tools only on these models:

- Claude 3.x
- Opus 4.0–4.7
- Sonnet 4.0–4.6
- Haiku 4.5

On any other model you have to list them in `tools` or `allowedTools`, for example:

```ts
allowedTools: ['TaskCreate', 'TaskGet', 'TaskUpdate', 'TaskList', 'TodoWrite']
```

Check which model your session runs. If it falls outside that list, as Opus 5.5 and Opus 5.6 do, name the tools you want.